**`anthropic_beta_agent.<name>.version` as a reference in `predefined_agents`**

`anthropic_beta_agent.researcher.version` is an attribute reference, and using it in a `predefined_agents` entry makes that entry track the researcher agent. `predefined_agents` is the list of agents that an agent can delegate to, or that a workflow can use, in the Anthropic Terraform provider's multiagent settings. With the reference in place, the apply that changes the researcher updates the list too. Replace the reference with a literal `version`, and the entry remains pinned to that version.

```hcl
{ agent = { id = anthropic_beta_agent.researcher.id, version = anthropic_beta_agent.researcher.version } }
```